**A key ARN arrives by email: what comes next?**

A message containing an ARN doesn't prove whose key it is. If the key belongs to someone other than your customer, that party would control how the customer's data is encrypted under Enterprise Frontier Safeguards (EFS) on Claude Platform, and Anthropic performs no ownership check that would catch it. Look up the AWS account in records you already hold, or ask a contact you already trust. Do the same for a Google Cloud project or Azure tenant. Add the key only after this ownership check.